**Can I simulate Zoom's URL validation challenge myself before registering the webhook?**

Yes, with curl. The challenge is called CRC (Challenge-Response Check), and the webhook server example in the partner-built Zoom plugin (`anthropics/knowledge-work-plugins`) tests it by sending a POST to `/webhook` with `Content-Type: application/json`. The body carries `"event": "endpoint.url_validation"`, a `payload.plainToken` and an `event_ts`.

```bash
WEBHOOK_BASE_URL="http://YOUR_DEV_HOST:3000"

curl -X POST "$WEBHOOK_BASE_URL/webhook" \
  -H "Content-Type: application/json" \
  -d '{
    "event": "endpoint.url_validation",
    "payload": {
      "plainToken": "test_token_123"
    },
    "event_ts": 1654503849680
  }'
```

A working server returns JSON with the same `plainToken` and an `encryptedToken`, which is the HMAC-SHA256 hash of the token made with your webhook secret:

```json
{
  "plainToken": "test_token_123",
  "encryptedToken": "..."
}
```